**Informational and irrelevant controls**

Not every entry in an organization's `controls` list is a pass-or-fail check. When calling `GET /v1/compliance/organizations/{organization_id}/security_posture` in the Claude Compliance API, you may see a control that is listed purely to inform; its `status` reads `descriptive`. You may also see a control that does not apply to the organization in question, and that one carries the `status` `not_applicable`. The two values answer different questions: what the control is for, and whether it applies.